**Tab, Shift + Tab and ESC in early Claude Code**

Tab and Shift + Tab received their roles in Claude Code 0.2.47 on April 2, 2025: Tab auto-completed file and folder names, and Shift + Tab toggled auto-accept for file edits. That version also added automatic conversation compaction for infinite conversation length, toggled with `/config`. In version 0.2.70 (April 17, 2025), pressing ESC once began to interrupt Claude immediately in Auto-accept mode.